A weather lookup that understands only `celsius` or `fahrenheit`, and always needs a place, can state those rules in its schema with `enum` and `required`. Having the Claude API enforce them takes one more line. In this Python SDK call to `claude-opus-5-6`, that line is `"strict": True`, the flag for strict tool use, whose guarantee covers responses that stop with `tool_use`.

```python
client = anthropic.Anthropic()

weather_tool = {
    "name": "get_weather",
    "description": "Get the current weather in a given location",
    "strict": True,
    "input_schema": {
        "type": "object",
        "properties": {
            "location": {"type": "string"},
            "unit": {"type": "string", "enum": ["celsius", "fahrenheit"]},
        },
        "required": ["location"],
        "additionalProperties": False,
    },
}

response = client.messages.create(
    model="claude-opus-5-6",
    max_tokens=1024,
    messages=[{"role": "user", "content": "What's the weather in Seattle, WA?"}],
    tools=[weather_tool],
)
print(response.content)
```